Setting a thinking budget by hand, prefilling the assistant's reply, and switching thinking off all had no place in requests to Claude Fable 5 or Claude Mythos 5 at their launch on June 9, 2026. The first two, manual extended thinking budgets and assistant prefill, each drew a 400 error from the Claude API. The last, written as `thinking: {"type": "disabled"}`, was not supported. Both models offered exactly one thinking mode, which was always on: adaptive thinking.